Within the `thinking` object of a Claude Messages API request, `display` decides which text the returned thinking blocks hold. It has no effect on what Claude generates, on billing, or on the signature, and it may differ from one request to the next. Pairing `display` with the type `"disabled"` or `"between_tools"` returns a 400 error. If Claude skips thinking, the response has no thinking block under any `display` value.

```json
{
  "thinking": {"type": "adaptive", "display": "omitted"}
}
```